Felix built a small MCP server that runs on his laptop and queries a test database. After he signs in to his company's organization from Claude Code, `/mcp` shows `limited by your admin`. He tries adding the server again with `claude mcp add` and gets a refusal:

```text
not allowed by enterprise policy
```

The cause is a setting in the Enterprise Admin Console, which his company uses to manage Claude Code: **Allow local MCP servers** is off. With it off, developers may see `Your organization blocks MCP servers that run on this computer`, or `limited by your admin` in `/mcp`, and `claude mcp add` refuses a local server.

A developer's own settings files can't override console settings, so editing his configuration won't help. Felix asks an administrator to allow the server.